At 4 a.m. each day, a bakery chain's ordering tool is supposed to ask Claude to summarize yesterday's sales notes. No person is signed in at that hour, so the job runs as its own Google Cloud identity, a service account named `my-app`. Its first call ends in a permission error.

Claude Models on Google Cloud (Anthropic managed) controls access with IAM roles granted on the project. Sending messages is part of `roles/claude.user` (Claude User), so that is the role to bind to the service account:

```bash
gcloud projects add-iam-policy-binding my-project-id \
  --member="serviceAccount:my-app@my-project-id.iam.gserviceaccount.com" \
  --role="roles/claude.user"
```

The developer swaps in the real project ID and service account address, keeping the `serviceAccount:` prefix on the member. The read-only `roles/claude.viewer` would not be enough. If the error persists, she checks that `claude.googleapis.com` is enabled on the project, and allows a moment for the new grant to apply.